An integrations specialist at a retailer is comparing two permission rows for the same connector. One concerns a single tool and the other an OAuth scope, and he wants to know which values each can hold. The `anthropic_rbac_role_permissions` data source in the public-beta Anthropic Terraform provider gives each resource kind its own `action` vocabulary.

A `connector_tool` grant, which applies to one tool of a connector, carries a tool-access action, either `use` or `always_allow`. A `connector_scope` grant, which names an OAuth scope, carries the scope action `grant`. That value means the role may receive the named OAuth scope when tokens are minted for the connector. To learn which tool or scope a row refers to, he reads `tool_name` or `scope` under `resource`, alongside the `connector_id`.